**Reading the error from a failed sandboxed command**

Fixing a shell command that broke under Claude Code's Bash sandboxing starts with seeing what the command actually reported, since messages like `host is on the deny list` and `unable to unlink old` each have their own remedy. The error can be read in the transcript viewer. The keyboard shortcut that brings the transcript viewer up is `Ctrl+O`.